The archive action for an MCP tunnel is available in two places on Claude Platform, where tunnels are in research preview: the **MCP tunnels** list in the Claude Console, and the API. Archiving invalidates the tunnel token and detaches the domain. It appears as a step both in responding to a suspected breach and in decommissioning a tunnel.